Wholesale orders at a bakery pass through a small Python helper that Claude runs. On a bad product code the helper prints "failed" and quits, and nothing written down says which arguments it takes.

The helper belongs to an Agent Skill, a folder of instructions and scripts, and three pre-sharing checks cover its faults. Scripts should solve problems themselves rather than defer to Claude, error handling should be explicit and helpful, and each script should have clear documentation.

The developer makes the helper handle the cases it can resolve, and rewrites the remaining message as "Product 'rye_lg' not found. Available products: rye_large, rye_small". Since only a script's output consumes tokens when Claude runs it through bash, that message is what Claude has to work with. In `SKILL.md` she states the script's purpose, shows its command line, and says plainly that Claude should run it.